Workload Identity Federation supplies the identity of a Linked billing (beta) app's back end on Claude Platform. The back end presents short-lived tokens signed by an issuer belonging to the developer, with AWS, Google Cloud, and Kubernetes as typical examples. A provider outside the listed ones still works if it supports OpenID Connect, because it can be registered as a federation issuer. To add one from the app's **Client authentication** tab in the Claude Console, click **Register a new issuer**, fill in the details, and click **Register**.